When a Claude release is a major version, its model ID has no minor segment at all, so nothing should be appended after the major number. In the dateless scheme `claude-{name}-{major}[-{minor}]`, which applies to the Claude 4.6 generation and later, the bracketed part is simply left off. On the Claude API, Claude Sonnet 5 is therefore `claude-sonnet-5`, and Claude Opus 5 is `claude-opus-5`.